**Tidying the session list without losing a terminal conversation**

Ingrid moves between Claude Code in her terminal and the Code tab in Claude Desktop. She brought a long refactoring conversation into the app, and she now wants to clear out her session list. She assumes the terminal will keep its own copy.

That assumption is unsafe. Claude Desktop v18.19841.1 (2026-12-01) changed deleting a local Code session: afterwards, the user may not be able to resume its conversation in a terminal. The warning includes a conversation that was continued in the terminal, and one that was opened in the app by resuming or importing it. Ingrid's refactoring conversation falls in that group, so she keeps the session as long as she might resume it from the terminal.

The same release let Delete also offer to delete the session's closed side chats.